The `nda-review` skill of the commercial-legal plugin (Anthropic's claude-for-legal repository) instructs Claude to check `## Matter workspaces` in the practice-level CLAUDE.md. If `Enabled` is `✗`, which is the default for in-house users, the skill works from practice-level context and the matter machinery stays invisible. If workspaces are enabled but no matter is active, Claude is told to ask: "Which matter is this for? Run `/commercial-legal:matter-workspace switch <slug>` or say `practice-level`."